**Making the reply start with chosen words**

For a trivia night app, Samir wants Claude to answer multiple-choice questions with the letter first. At the moment he digs the letter out of a full sentence with pattern matching.

The Claude API technique for this is prefill: ending `messages` with an `assistant` message. The response content then continues immediately from the content of that message, which constrains part of the model's response.

```json
[
  {"role": "user", "content": "What's the Greek name for Sun? (A) Sol (B) Helios (C) Sun"},
  {"role": "assistant", "content": "The best answer is ("}
]
```

Here the response picks up right after the open parenthesis. Prefill works only on models that support it. On models that don't, creating a message that ends with a partial `assistant` response returns a 400 error, so Samir has to confirm that his chosen model supports prefill before relying on it.